**Q: A user just finished the Slack OAuth flow and my Java backend is holding the result. What values does Claude Managed Agents accept to describe that login for Slack's MCP server?**

Use `BetaManagedAgentsMcpOAuthCreateParams.builder()`. It produces the `auth` value of an MCP OAuth credential, which you store in a vault (the Managed Agents store for MCP server credentials, under `client.beta()`). The builder takes four things: `mcpServerUrl`, `accessToken`, `expiresAt` and `refresh`.

```java
var oauth = BetaManagedAgentsMcpOAuthCreateParams.builder()
    .mcpServerUrl("https://mcp.slack.com/mcp")
    .accessToken("xoxp-...")
    .expiresAt(OffsetDateTime.parse("2026-04-15T00:00:00Z"))
    .refresh(refreshSettings) // a built BetaManagedAgentsMcpOAuthRefreshParams
    .build();
```

`mcpServerUrl` names the MCP server that the token is for, and `refreshSettings` stands for your refresh configuration. Hand the finished object to `.auth(...)` on `CredentialCreateParams`.